**Q: Where do I report harassment in the claude-tag-plugins community, and what happens to my report?**

Send it to opensource@anthropic.com. The Code of Conduct for anthropics/claude-tag-plugins says that abusive, harassing or otherwise unacceptable behavior may be reported at that address to the community leaders responsible for enforcement. It makes two commitments about what follows. First, all complaints will be reviewed and investigated promptly and fairly. Second, all community leaders are obligated to respect the privacy and security of the person who reports an incident.